`created_at` and `sources` are read-only attributes of `anthropic_beta_claude_tag_slack_channel`, the Anthropic Terraform provider's resource for a Slack channel set up for Claude Tag. `created_at` is the time the channel was set up, by whichever route, and it does not change for as long as `id`, the channel's identifier, does not. `sources` gives, for each setting, the settings level that its value in `settings` comes from.